**What happens if plans change?**

A nurse whose shifts are sometimes swapped at short notice has spotted a day trip she likes. Before committing, she wants to know what the rules are if she has to cancel, and whether other people enjoyed it.

In the Civitatis plugin for Claude, which helps travelers find and book tours and activities, she taps into the activity to open its full details. Four things appear there: real photos, a description, the cancellation policy and traveler ratings.

The cancellation policy answers her first question directly, and the traveler ratings speak to the second. The photos and description let her see what the outing involves. She can tap into any activity in the same way, so she opens two similar trips and compares their cancellation policies before choosing one.